**I'm new to the Claude Agent SDK. If my hook edits a tool's arguments before it runs, do I also have to approve the call in the same hook? I'd rather not bypass the usual permission checks.**

You don't have to. A `PreToolUse` hook, which runs before a tool call, changes the arguments by returning `updatedInput`, and it has three workable choices for `permissionDecision`:

- Omit it, and the modified input still applies through the normal permission evaluation. This is the one you want.
- Return `'allow'` to auto-approve the modified input.
- Return `'ask'` to show the modified input to the user for approval.

Avoid `'defer'` here, since it drops the modified input.